**We're weighing a provider change ourselves, so I'm curious about the backstory. What pushed ASAPP away from the AI provider it used before Claude?**

The trouble was how sensitive information had to be handled. According to Anthropic's case study, ASAPP, which builds AI customer service products for contact centers, ran into limitations with its initial foundational AI provider. Using that provider's models meant sending requests over the public internet, so ASAPP had to implement complex processes around each exchange. First it identified sensitive information and removed it before sending a request. Then it reinserted that information into the response that came back. The case study does not name the earlier provider. ASAPP's search for a more secure solution led it to Claude in Amazon Bedrock.